**Does submitting my plugin also cover the MCP server it uses?**

*My plugin's `.mcp.json` references a remote MCP server that my company operates. I assumed one plugin submission to Anthropic's directory takes care of everything.*

There is a second step. When a plugin points at a remote MCP server that you run, submit that server to the directory as a connector too. The case looks like this, with your own server's URL in place of the placeholder:

```json
{
  "mcpServers": {
    "expenses": {
      "type": "http",
      "url": "https://mcp.example.com/mcp"
    }
  }
}
```

The plugin itself goes in through the developer portal at claude.ai/directory/manage, under **Submit new** and then **Plugin bundle**. A plugin with only a skill has no server to submit.